Two lines on the migration checklist at a wind-turbine inspection company are highlighted in red, and a colleague covering the shift wants to know why. The checklist moves self-hosted Claude Managed Agents on Google Kubernetes Engine (GKE) from the Agent Sandbox `v1alpha1` API to `v1beta1`, and those two actions carry warnings.

The first is the cluster upgrade. GKE can't return to 1.35, and rolling back to Managed Agents release 0.16.0 or earlier needs 1.35, so leaving that version removes the option.

The second is patching `storedVersions`, the status field where each Agent Sandbox custom resource definition (CRD) records its stored API versions. Every object must be re-stored as `v1beta1` before that patch, and Kubernetes doesn't verify that it was. Any object that was missed can't be read or deleted once `v1alpha1` is gone.